Claude for Outlook, the Claude add-in for the Outlook inbox and calendar, works in Outlook on the web, in both new and classic Outlook on Windows, and in Outlook on Mac. Anthropic's Claude changelog attaches two requirements. Outlook on Windows and Outlook on Mac need a Microsoft 365 subscription, and the user's mailbox must be on Exchange Online whichever client is used.